The advisor, a model consulted for strategic guidance, exists on two Claude Platform surfaces: as a server tool on the Messages API and as the `advisor` setting in Claude Managed Agents (beta, advisor not available on Amazon Bedrock). The Managed Agents version differs in configuration, since it has no `max_uses`, `max_tokens`, or `caching` fields. It also differs in delivery, because advice arrives through thread events rather than `advisor_tool_result` blocks.